January 22, 2027 is the Claude API retirement date for Claude Opus 4.5, whose model ID is `claude-opus-4-5-20251101` and whose deprecation came on November 23, 2026. One other model shares the Deprecated state, in which a model keeps working although Anthropic has stopped recommending it. That model has been deprecated since June 9, 2026, has its retirement marked "To be announced", and is `claude-mythos-preview`.